A trade journalist writing about AI tools for lawyers and accountants wanted to quote an information company on customizing a model, and to be clear about whether it described results or hopes. Thomson Reuters, a global content and technology company serving professionals in legal, tax, accounting, compliance, government and media, appeared in Anthropic's July 10, 2024 announcement on fine-tuning Claude 3 Haiku in Amazon Bedrock. Fine-tuning creates a customized version of the model. The company said it had already seen positive results with Claude 3 Haiku, while the gains from fine-tuning were anticipated. Joel Hron, Head of AI and Labs, said: "By optimizing Claude around our industry expertise and specific requirements, we anticipate measurable improvements that deliver high-quality results at even faster speeds." The journalist framed the quote as an expectation.